**`runner.until_done()` and `runner.close()`**

`until_done()` and `close()` are methods on the Anthropic Python SDK tool runner returned by `client.beta.messages.tool_runner()`. Exiting the loop early does not end the runner, so `runner.until_done()` can resume it and return the final message. `runner.close()` stops a runner that will not be resumed and also ends its OpenTelemetry span. The async runner uses `await runner.close()`.

```python
for message in runner:
    break

final_message = runner.until_done()
```